A sleeping or offline computer, a closed Claude desktop app, or a VPN or firewall in the way can each keep Claude Science (beta) from running code on your own machine. Wake the computer, get it online, open the app, look for anything blocking the connection, and then choose **Try again**. The notice these steps address sits above the message box and reads **Can’t reach** plus the name of your computer.